Claude enterprise search is the pre-configured "Ask Your Org" project on Team and Enterprise plans, and it searches work tools through connectors. When those connected tools stop working, one check is whether the connector was recently disabled at the organization level. Two other steps belong to the same troubleshooting routine: revisit Settings > Connectors to verify authentication status, and try disconnecting and reconnecting the connector that has the problem.